A contracts manager already described her employer while setting up one legal assistant. Starting a second, she is surprised that it still has questions and wants to know what carries over. The cold-start-interview skill of Anthropic's privacy-legal plugin draws the line. The company profile shared by the claude-for-legal plugins, kept at `~/.claude/plugins/config/claude-for-legal/company-profile.md`, holds practice setting, company name, industry, what the company sells, size, jurisdictions, regulators, risk appetite and escalation names. The skill says these should not be re-asked once the profile exists. Plugin-specific questions stay with each plugin; the examples it gives are playbook positions, review framework, house style and supervision model. She can expect the privacy-legal setup to skip her company's size and industry while still asking about her playbook positions and house style.